Lucía builds the mobile checkout screen deep inside a huge monorepo. Claude Code keeps picking up instructions about backend deployment, written by another team in a parent folder, and she has considered renaming their file on her machine to silence it.

Claude Code has a setting for this, `claudeMdExcludes`. CLAUDE.md files hold persistent instructions for Claude, and in a large monorepo the ones in ancestor directories may have nothing to do with the work at hand. The setting takes a list of paths or glob patterns and skips the files that match:

```json
{
  "claudeMdExcludes": ["**/monorepo/CLAUDE.md"]
}
```

One file is out of reach. If her organization has deployed a managed CLAUDE.md for all users on the machine, `claudeMdExcludes` can't exclude it.